# Questions and answers: Claude Tag credentials in the Activity Feed

These answers concern credentials in a Claude Tag Bundle. The Claude Tag API is in beta and open to Claude Enterprise organizations only, and events are recorded while the Compliance API is on.

**I replaced a secret with the API. Why is there no rotated event?**
An API replacement is recorded as `ccr_agent_proxy_credential_updated`, and the credential's `id` stays as it was.

**Why did a credential's `id` change?**
When a person types a replacement secret into claude.ai, the credential receives a new `id`, and the feed records `ccr_agent_proxy_credential_rotated`.

**Does every rotated event mean a new `id`?**
No. An `oauth2_authorization_code` credential retains its `id` through a sign-in or an automatic renewal, although the event is `ccr_agent_proxy_credential_rotated`. That event lacks a Bundle ID.

**Why do I see a creation and a deletion after someone signed in?**
That pair is how a sign-in for an `mcp_oauth` credential is recorded: one credential created, and a different one deleted.

**What are the provisioning events?**
They track a credential that a person submits for approval through a setup link in claude.ai. `ccr_agent_proxy_provisioning_link_submitted` marks the submission. The outcome is `ccr_agent_proxy_provisioning_link_enabled` if approved or `ccr_agent_proxy_provisioning_credential_rejected` if rejected.

**What does `host_constraint` mean in `updated_fields`?**
On `ccr_agent_proxy_credential_updated`, it is the feed's name for the credential's `allowed_hosts`. The fields `display_name` and `auth` appear under their own names.

**I changed only `path_prefixes`. Where is the event?**
Look among the rule events, which cover domain entries and the hosts and paths that get a credential. A change limited to `path_prefixes` records `ccr_agent_proxy_rule_updated` and nothing else.